A sales manager is in a Slack channel with her team, planning next week's customer visits. She wants Claude to check her own schedule and her own customer records while everyone discusses the plan, without leaving the conversation to look things up by hand.

Anthropic's Claude changelog entry dated September 24, 2026 covers this case. It announced a beta feature that lets Claude Tag (beta) use a person's own connectors for a request that person makes in a Slack channel. A connector here is a link to something like a calendar, a drive, or accounts in the CRM. The manager makes her request in the channel, and Claude Tag can draw on her connectors for that request. The changelog marks the feature as Beta, lists Slack as its surface, and gives Team as the account type.